Hollis administers an MCP server used by many teams, some running older client software. He plans to let agents subscribe to build failures, and he worries that the untouched clients will start receiving messages they can't parse.

The MCP Events extension, defined in SEP-3415 (created 2026-10-05) for protocol revision `2026-07-28` and later, avoids that. Outside of `events/*` requests, which clients themselves start, it adds exactly one message: `notifications/events/list_changed`. A client receives that notification only if it opts in on a `subscriptions/listen` stream, using the filter field `eventsListChanged`.

A client that never sends an `events/*` request and never opts in sees nothing new. Neither client nor server changes its core protocol behavior when the other side lacks Events support, so Hollis's existing clients are served as before.